**Redo plugin in Claude: what can I do to an individual return?**

The Redo plugin's skill for this is redo-process-return. According to the plugin's Claude marketplace listing, it is used when a Redo merchant wants to take any of seven actions on a return: accept, reject, refund, restock, approve, close or reopen it. The same skill applies when a merchant asks why a return can't be processed. Its coverage includes finding the return and confirming each item. Questions about store-wide numbers, such as return rates, belong to the plugin's other skill, redo-analytics.